**Case study: one bottleneck as the reason for a port**

According to Anthropic's July 16, 2026 guide to code migrations with Claude Code, a language migration still needs a justifiable business case, but the case can now be modest: one chronic bottleneck, or a year of memory-bug patches in the changelog, can be enough. Cost is the reason the bar has dropped without vanishing. Anthropic says a million-line migration no longer takes $3 to $4 million in engineering resources across a four-year project, though such projects still run to tens or hundreds of thousands of dollars or more.

**The problem.** Mike Krieger, co-lead of Anthropic Labs, works with a team whose internal tool reaches users as a single binary. Producing that binary with the Python toolchain took roughly eight minutes per platform, and each release meant a 30-minute wait across the build matrix. This compile step was the impetus for his project.

**The method.** Over a weekend, Krieger migrated the Python codebase to 165,000 lines of TypeScript. The effort involved hundreds of agents, eight phase gates, and three adversarial review rounds. A final parity check diffed the output of every command against the Python original. Like Jarred Sumner on the Bun port, he used Claude Fable 5 for key steps, particularly in an advisory pattern that combined multiple model classes to optimize token consumption. Anthropic described Fable 5 then as its most capable generally available model and credited it and Claude Opus 4.8 with particular skill at delegating, directing, and verifying parallel subagent workstreams while finding multiple paths toward stated goals.

**The result.** The same compile dropped to about two seconds, the binary started 6x faster, and the team was able to retire a separate deployment pipeline.